**Q: Is it true that Anthropic pitches Sonnet only for light jobs like support chat, and that financial analysis always calls for Opus?**

That isn't how Anthropic's financial services guide to building autonomous AI agents frames it. The guide positions Claude Sonnet models as balancing strong performance with efficiency, and it calls them ideal for complex tasks such as financial analysis and risk assessment. Customer support is the guide's example for Claude Haiku models, which it aims at high-volume, cost-sensitive applications. Claude Opus models are what it positions for the most demanding applications, those requiring deep reasoning and comprehensive analysis. Financial analysis is therefore a use that the guide explicitly names for Sonnet.